**Q: When auto mode in Claude Code denies a tool call, is there any way for a hook to say "you can try that again"?**

Yes, through the `PermissionDenied` event, which fires for auto-mode denials. The hook returns `retry: true` inside `hookSpecificOutput`:

```json
{
  "hookSpecificOutput": {
    "hookEventName": "PermissionDenied",
    "retry": true
  }
}
```

This tells the model that it may retry the denied tool call. It has one exception: Claude Code ignores `retry: true` for no-verdict denials, so the field has no effect in those cases. As with other JSON output, exit 0 and print only the object to stdout.